# Removing an import in Claude Desktop: questions and answers

These answers apply to Claude Desktop connected to Claude for Government, which can import from Claude for Government Web (the web app) or from a zip file exported on another computer.

**Where do I remove an import?**
Open **Settings**, then **Import & export**. The **Import history** list has a **Remove** button beside each import and **Remove all** for every import listed. The dialog tells you how many conversations and projects will be deleted before you confirm.

**I kept chatting in an imported conversation. Are my new messages safe?**
No. Removing the import deletes any imported conversation you have continued since, new messages included, and you cannot undo it.

**Are my project files deleted too?**
They are not. Files of imported projects stay on your computer until you delete them yourself. By default they are in `Claude/Projects` in your home folder.

**Does removing a zip file import clear everything it brought?**
Other data from that import, such as memory and skills, is left on the computer.

**I ran both kinds of import, removed one, and a conversation disappeared. Why?**
A conversation that exists in both the web app import and the zip file import is deleted when you remove the older of the two. The older one is the lower entry under **Import history**.

**How do I get that conversation back?**
Run the other import again. There is a side effect when the other import is the web app import: your web app projects then appear twice.